# Pull request feedback: adding Claude Mythos 5.1 to a Rust summarizer on Amazon Bedrock

The submitted diff builds a Rust SDK client for the `bedrock-mantle` endpoint, through which Claude in Amazon Bedrock offers the Messages API:

```rust
use anthropic::{
    platforms::bedrock_mantle,
    types::messages::{MessageCreateParams, MessageParam},
};

let client = bedrock_mantle::ClientBuilder::from_env()
    .region("us-east-1")
    .build()?;

let question = MessageParam::user("Hello, Claude");
let params = MessageCreateParams::new("claude-mythos-5-1", [question], 1024);
let message = client.messages().create(params).await?;
println!("{}", message.text());
```

**Approved: client setup.** `bedrock_mantle::ClientBuilder::from_env()` followed by `.region()` and `.build()?` is the right construction. Passing the model, the messages and the token limit to `MessageCreateParams::new`, awaiting `client.messages().create(params)`, and reading `message.text()` are all correct too.

**Blocking: model ID.** IDs on this endpoint start with the `anthropic.` provider prefix, and this one lacks it. Claude Mythos 5.1 is `anthropic.claude-mythos-5-1`, following the same pattern as `anthropic.claude-opus-5-5` for Claude Opus 5.5.

```rust
let params = MessageCreateParams::new("anthropic.claude-mythos-5-1", [question], 1024);
```

**Blocking: access.** Claude Mythos 5.1 has limited availability on `bedrock-mantle`, and access depends on verification. Please confirm that verification is done before merging. Dropping back to Claude Mythos 5 (`anthropic.claude-mythos-5`) would not avoid this, because the same limit and verification requirement apply to it.

**Optional: the remaining call sites.** The description says other modules still name an older Claude Opus model. Claude Code can handle that change with the `/claude-api` command, for instance `/claude-api migrate this project to the latest Claude Opus model`. Put that in a separate pull request, and check that each resulting ID keeps its prefix.